Claude can draft two parts of a nonprofit's AI use policy, in a step from Claude Academy's tutorial. An Owner pastes anonymous staff check-in responses into the organization's Claude account and asks for decision 2 (the encouraged, ask-first and not-permitted lists) and decision 5 (tools and connectors), using staff's own language. The prompt adds four fixed rules: no client health or disability records, human review before anything external, no impersonation, and no personal AI accounts for work. An Owner may do this before the policy is signed, and reviews the result with the signer before it goes in the policy.